The Treblle plugin appears in the Claude plugin marketplace under two categories, Engineering and APIs. Its developer tier is Verified. That label has a specific meaning in the marketplace: Verified plugins come from developers whose identity Anthropic has verified, so the tier describes who stands behind the Treblle plugin.